Long server-tool turns get more iterations in a Claude API batch than in a synchronous request, though the server-side agentic loop otherwise behaves the same and all server tools are available. The higher per-turn limit can still be hit. A developer then resumes the work by submitting another request with the content that came back. The signal for this situation is a `stop_reason` of `"pause_turn"` on the response.